The one-lever-per-diff rule in Claude API cost optimization means that every cost lever (a single change such as adding prompt caching or lowering effort) is applied as its own code diff. Isolating the change keeps a revert clean and lets its effect be attributed. Once the diff is in, the eval that covers the lever's traffic class is run again. Pass rate and cost per task are then read together and compared with the previous kept configuration. Only the first lever is compared with the original baseline.